**Q: My extended thinking call with `budget_tokens` set to 1024 fails on claude-sonnet-5-5. What kind of error is this?**

It is a 400 error of type `invalid_request_error`. Claude Sonnet 5.5 does not accept the legacy manual-budget form of extended thinking, where you set the type to `"enabled"` and pass a token budget. This request, made with the Anthropic Python SDK, triggers it:

```python
import anthropic

client = anthropic.Anthropic()

client.messages.create(
    model="claude-sonnet-5-5",
    max_tokens=4000,
    thinking={"type": "enabled", "budget_tokens": 1024},
    messages=[{"role": "user", "content": "Explain quantum computing."}],
)
```

The number 1024 is not the cause, because the `"enabled"` form itself is unsupported on this model. Claude Sonnet 5.5 uses adaptive thinking, `thinking={"type": "adaptive"}`, in which the model decides how much to think for each request. You steer how hard it thinks with `output_config={"effort": ...}`.